**`Account` fields in the Salesforce REST API reference**

`Account` is the first sObject (Salesforce object type) in the list of common objects kept by the salesforce-api skill, part of the salesforce plugin in Anthropic's anthropics/claude-tag-plugins repository. Its common fields are given as `Name`, `Industry`, `Type`, `AnnualRevenue`, `NumberOfEmployees`, `BillingCity/State/Country`, `Website`, `Phone`, `OwnerId` and `ParentId`. These names can appear in a search specification, as in this SOSL object spec from the same reference:

```
Account(Id, Name WHERE Industry='Tech' ORDER BY Name LIMIT 10)
```